**One automatic retry for script-supplied MCP credentials in Claude Code**

When a remote MCP server gets its credential from a helper script and rejects it on a tool call, Claude Code runs the script again and retries the call a single time before reporting a failure. The setting for that script is `headersHelper`, and the error that follows a failed retry is `MCP server "<name>" rejected the credential from its headersHelper (check the helper and run /mcp to reconnect, or to authenticate if the server also uses OAuth)`. Confirm the script's output is something the server accepts. A reconnect from `/mcp` then executes the helper once more.